Official marketplace names are a group of reserved names in Claude Code: `claude-code-marketplace`, `claude-code-plugins`, `claude-plugins-official`, `anthropic-marketplace`, `anthropic-plugins`, `agent-skills`, `anthropic-agent-skills`, `life-sciences`, `knowledge-work-plugins`, `claude-for-legal`, `claude-for-financial-services`, `financial-services-plugins`, `first-party-plugins`, and `claude-tag-plugins`. A plugin marketplace can't take one of them, with one exception: the marketplace comes from a `github` or `git` marketplace source (the object saying where the marketplace file is fetched) under `github.com/anthropics/`.